A tool that already has a name, a description and a JSON schema for its arguments needs one more property before the Claude API enforces that schema. The extra property sits beside those three at the outermost level of the definition. It is `"strict": true`, and the feature it activates is called strict tool use. The schema must stay within the supported subset of JSON Schema.

```json
{
  "name": "book_trip",
  "description": "Book a trip for a group",
  "input_schema": {
    "type": "object",
    "properties": {"passengers": {"type": "integer"}},
    "required": ["passengers"],
    "additionalProperties": false
  },
  "strict": true
}
```